**Finding out who a Claude user is from a connector's authorization server**

To identify a person who chose **Continue with Claude** while adding an MCP connector, the developer's authorization server needs a signed ID token. It gets one through an authorization code flow protected with PKCE: it issues its own sign-in request, waits for the person's approval, and then trades the code it receives for the token. The destination of that request is Anthropic's OpenID provider at `auth.claude.com`. Sign-in with Claude for connectors is in beta.